**Q: We have an organization in Claude Console and already call the Claude API every day. I assume the Plugins API works for us too?**

It doesn't. The Plugins API, which inventories and manages an organization's plugins, is offered only to organizations on a Claude Enterprise plan. Claude Platform organizations, the ones you administer in Claude Console, can't use it.

A second exclusion applies as well: an organization that has HIPAA readiness enabled has no access to the Plugins API. Before you build anything on endpoints such as `GET /v1/organizations/plugins`, confirm both conditions: the organization is on Claude Enterprise, and HIPAA readiness is not turned on for it.